Marcus, a cloud engineer at a retailer, reaches Claude through AWS and has temporary AWS credentials in his shell. A teammate's snippet for looking up one agent thread uses an Anthropic API key and host, which does not match his setup.

On Claude Platform on AWS, Get Session Thread, the beta Managed Agents endpoint that returns one execution thread of a session, has a regional host and a SigV4-signed request:

```bash
curl https://aws-external-anthropic.$AWS_REGION.api.aws/v1/sessions/$SESSION_ID/threads/$THREAD_ID \
    -H 'anthropic-version: 2026-10-21' \
    -H 'anthropic-beta: managed-agents-2026-04-01' \
    --aws-sigv4 "aws:amz:$AWS_REGION:aws-external-anthropic" \
    --user "$AWS_ACCESS_KEY_ID:$AWS_SECRET_ACCESS_KEY" \
    -H "x-amz-security-token: $AWS_SESSION_TOKEN" \
    -H "anthropic-workspace-id: $ANTHROPIC_AWS_WORKSPACE_ID"
```

The region appears in both the hostname and the `--aws-sigv4` value. The access key and secret go to `--user`, the session token travels in `x-amz-security-token`, and the workspace is named in `anthropic-workspace-id`. Marcus exports those variables plus the two IDs and runs the command.